After Claude draws a chart inside a conversation at claude.ai, on web or desktop, the user may want it on a slide or in the hands of collaborators. Hovering over the visual reveals options for both. For slides, the user copies it as an image. When collaborators should get an interactive version, for instance a correlation matrix with clickable cells, the option to pick is Save as Artifact.